**Q: I run Claude Code with a 1M context window. If it falls back to another model, would I even know that I have less room?**

Since Claude Code 2.1.286, you're told when a fallback takes you from 1M to 200K tokens. That release, dated September 30, 2026, improved two messages to say when a model fallback dropped the context window from 1M to 200K tokens: the model fallback notice and the autocompact-thrashing error.

If you hit the autocompact-thrashing error in a session that you believed had 1M tokens, read the message closely, because it states when a fallback made that drop. The fallback notice carries the same information.